**An announced key that the API does not return yet**

In January 2027, a developer on a fitness-coaching app tries to download the newly announced signing key for a test fixture. The key listing returns only the familiar ECDSA entry, and the developer suspects a bug.

The behavior is expected. For the Access Transparency transparency log (in beta, for eligible customers, on the Compliance API), the `log_keys` array from `GET /v1/compliance/transparency_log/keys` lists the ML-DSA-65 key only once that key starts signing. Checkpoints, the signed statements of the log's size and root hash, carry two signatures when served from February 5, 2027: one from the ECDSA key and one from the ML-DSA-65 key. Checkpoints served earlier have the ECDSA signature alone. The fixture set should therefore include both shapes, since a checkpoint the app saved before that date has a single signature line and later ones have two.